The upgrade looked trivial to the two developers behind a craft brewery's recipe-scaling tool. It calls Claude Opus 5.5 through a cloud provider's service, and Claude Opus 5.6 has the same prices, with thinking and tool choice settings that carry over. They booked ten minutes for it.

One item needs attention before that slot. Claude Opus 5.6 has a data retention requirement, and it must be met by anyone who has ZDR (zero data retention) or who uses a cloud platform. The brewery's tool falls under the second condition simply because of how it reaches the model.

The starting model makes no difference here: the step appears for every Opus and Sonnet model on the migration checklist. For code on Claude Opus 5.5, it is one of two things to check first. The other is whether the code edits earlier turns.